**`setMcpServers()` and built-in servers**

`setMcpServers()`, the TypeScript Agent SDK method for changing a session's MCP servers, does not accept an entry for a built-in server that the Claude Code CLI started at startup. If a call names such a server, Claude Code drops that entry. The dropped entry is reported in the `errors` record of the `McpSetServersResult` that the call returns.

```typescript
function logErrors(result: McpSetServersResult) {
  for (const [key, text] of Object.entries(result.errors)) {
    console.log(key, text);
  }
}
```